# Worked example: a first run of legal-builder-hub

Suppose a lawyer has installed legal-builder-hub from the anthropics/claude-for-legal repository, has set up no other legal plugin yet, and is working inside a project folder. She runs the plugin's practice-profile interview, which asks what kind of lawyer she is and recommends a starter pack of community legal skills to install:

```
/legal-builder-hub:cold-start-interview
```

Because the working directory is not her home directory, the skill has Claude raise the install scope check before the orientation. It says once that the plugin may be project-scoped, which would limit it to files in this directory, and asks whether to continue or pause to reinstall user-scoped per QUICKSTART.md. She continues, accepting that she will have to move documents into the folder.

No file exists at `~/.claude/plugins/config/claude-for-legal/company-profile.md`, so Claude asks the company questions and saves her answers there using `references/company-profile-template.md` from the plugin root. It reports: "I've saved your company profile — the other legal plugins will read it and skip these questions."

Part 0 covers her role and her integrations. Say she has two MCP connectors. A tool call to the first succeeds, which earns a ✓. The second is declared in `.mcp.json` but untested, so the skill requires ⚪ plus a one-line how-to for confirming it, since a ✓ would suggest a working connection that nobody has verified.

The five questions on practice type, industry, team and tooling comfort come next. Claude matches her profile to registry skills, recommends a starter pack and shows each skill's SKILL.md summary. She picks, and Claude installs her choices.